User-configurable limits are limits that an organization sets for its own workspaces on the Claude API. They are optional and come in addition to the service-configured limits, which the API enforces at the organization level. The two differ in origin and in scope: the service configures one set and applies it to the organization, while the organization chooses the other set and applies it to workspaces.